**Members denied, but the block is missing**

A call that denies a directory connector's waiting members and also blocks the connector can succeed at the denial and fail to record the block, because the steps take effect separately. Sending the call again completes it. The Claude API reports this state from Deny Connector Request (`POST /v1/organizations/connector_requests/{directory_connector_id}/deny`) as a `503` whose error code is `block_not_recorded`. The block in question is the Connector Request Block requested with the `block` body parameter. Only Claude Enterprise organizations can use this beta Connectors API endpoint, not Claude Platform (Claude Console) organizations or those with HIPAA readiness enabled.